Mei's TypeScript agent, built on the Claude Agent SDK, often makes several tool calls in one batch. She added a reminder about her team's naming conventions after each successful call, and now the same paragraph lands in the conversation again and again.

The `PostToolBatch` hook fits her case. Hooks are callbacks that the SDK runs on agent events, and this one fires when a full batch of tool calls resolves. It runs once per batch, before the next model call, so conventions can be injected a single time for the whole batch. `PostToolUse`, which she was using, fires when an individual tool call succeeds.

Mei moves her callback from the `PostToolUse` key to the `PostToolBatch` key in the `hooks` object of her `options`. The event is TypeScript-only, so a Python SDK agent can't register it.